# Questions about Claude Cowork projects on Team and Enterprise plans

These answers cover projects in Claude Cowork, which gather related tasks into workspaces with their own files, context, instructions, and memory.

**Where can our members use Cowork?**
Desktop access comes with all paid plans: Pro, Max, Ultra, Team, and Enterprise. Web and mobile access is in beta on Team, and on Enterprise it is available when an owner enables it. Pro, Max, and Ultra plans also have Cowork on web and mobile.

**Can a member share a project with colleagues?**
Yes, sharing is available on Team and Enterprise plans, and Cowork projects share the same way as projects in Claude. A member gives people in the organization "Can view" or "Can edit" access and can change or remove it later. Projects on the new version of projects (beta) can't be shared.

**Can we share with a group?**
Group sharing is in beta for Enterprise plans.

**Does a project follow a member to another device?**
New projects created in Cowork are saved to the member's Claude account and can be picked up from other devices. The exception concerns Chat and Cowork unified, which brings the combined chat and Cowork experience to Team and Enterprise plans. Without it, a project created from an existing folder on the computer stays on that computer and isn't saved to the account.

**Can developers open these projects in Claude Code?**
That depends on the version. Classic projects aren't available in Claude Code. The new version of projects (beta) works in Claude Code where it's turned on.